About 20 minutes of administrative work per client interaction, and more than 1.6 million hours in total, is the amount of admin that one Claude-based sales platform estimated it had automated. Post-call admin of this kind includes CRM updates, follow-up emails and call notes. The estimate came from Attention, which builds AI agents for sales operations, and it was reported in Anthropic's case study of that company.